When adding up the size of a request that continues a stopped Claude turn, include the token itself. It counts against the request size limit of the Claude API, or against the platform's limit when Claude is called through a cloud platform. How much room it takes depends on the incomplete block, since the two grow together, and for that reason a size-capped header or column is unsafe storage. This value is the resumption token of the beta feature Resumable Messages.